**Decision Guide: Which Status-Reporting Request to Make in Claude.ai**

Status reporting done by hand means combing through tools and messages for updates and decisions. Claude in Claude.ai turns those hours into minutes by building a task tracker from your connected tools. The right next request depends on what you need from that tracker.

| Your situation | What to do |
|---|---|
| One task is stuck and you want the full story | Ask for a deep dive on the blocker |
| Executives need a short summary | Ask for a one-page leadership report |
| The same report recurs | Create a custom Skill |
| Some work streams have little written record | Specify how to handle missing information |

**Choose a deep dive** when a single blocker needs its full context. Ask Claude to find every mention of it across Slack, email and meeting notes and to show the complete escalation history and current status.

**Choose a leadership report** when readers need an executive summary. Claude can condense tracker data onto one page, covering for example the overall progress percentage, the number of blockers, the workstreams at risk and the top 3 items needing executive attention.

**Choose a custom Skill** for recurring reports. A Skill embeds all the steps of the process. Once it exists, mentioning its name or description anywhere in Claude triggers Claude to run the workflow automatically.

**Add a missing-information rule** if Slack may hold no discussion of a work stream or Drive files may not have been updated. Seeing "no progress documented" is better than having the gap silently smoothed over. One sentence in the prompt covers it: "If you don't find information for a work stream, note that explicitly rather than omitting it."